**Frequently asked: what may I send while an outcome is under way?**

In Claude Managed Agents (beta), a `user.define_outcome` event gives a session an outcome: a deliverable plus a rubric that a grader checks, with the agent revising until a terminal result.

*Can I submit two outcomes so that they run side by side?*
No. A session handles one outcome at a time. Hold the second `user.define_outcome` until the first has produced a terminal `span.outcome_evaluation_end`, meaning a result of `satisfied`, `max_iterations_reached`, `failed` or `interrupted`.

*Does the second outcome start from nothing?*
It does not. History is retained across chained outcomes, so a slide deck requested second can follow from a report produced first.

*Should I prod the agent when it has been working for a while?*
Leave out "keep going" prompts, because the agent already knows to continue until the outcome is terminal. A `user.message` that changes direction, such as "group the chart by quarter", is allowed mid-outcome and is optional.

*Is that nudge always accepted?*
Two states refuse it. A session that is waiting on you (`stop_reason: requires_action`) or paused at its budget (`budget_reached`) accepts only settle events. A steering `user.message` sent then gets a 400, and so does a chained `user.define_outcome`. With async tools, the steering message is usually accepted at `requires_action`; that allowance covers neither the budget pause nor a chained outcome.

*Do I need a fresh session after the outcome ends?*
No. After a terminal result the same session can carry on as a conversation or take a new outcome.